The settings schema the Claude apps gateway uses to validate managed policies is the one bundled with the gateway's installed version. A top-level settings key introduced by a newer Claude Code release is therefore unknown to an older gateway, and an unknown top-level key fails boot. Upgrade the gateway before adding such a key to a policy's `code` or `cli` block. Smoke-test any new policy on one client before rolling it out.